**Q: Both actions and listeners can write to UI state in the email agent demo. If my task board changes unexpectedly, is there any record of it?**

The design says there is. The UI State and Components Specification for the email agent in anthropics/claude-agent-sdk-demos lists auditability among the benefits of its architecture, on the grounds that all state changes are logged.

UI state here means the persistent, structured data, such as expenses, packages or tasks, that is stored in the database and rendered by React components in the chat interface. Actions and listeners update it through `uiState.set`. Because the logging covers all state changes, an update to your task board is meant to be logged whether an action or a listener made it.